The administrator of a company's error tracker asks what stops the fixing agent from gaining more power if a colleague enables extra tools in a web dashboard. The Sentry autofix quickstart in anthropics/claude-quickstarts does not rely on one limit. The tool allow-list in `agent.yaml` restricts what the Claude Managed Agents agent can call, but that list can drift in the Console. The second bound sits on the credential itself. `SCOPES` in `src/sentry-login.ts` is narrower than what the Sentry MCP server advertises, and the script refuses a token that reports more. When that happens, `npm run sentry-login` says Sentry "granted more than this quickstart asked for", stores nothing, and leaves the old credential untouched.